# Troubleshooting Claude Tag after limiting it to certain channels

These entries assume that **Respond in all channels** is off on the **Slack** page under **Claude's access > Channels**, and that selected channels have **Enable Claude Tag in this channel** on. Claude Tag is the Claude app for Slack.

**Claude answers in a channel that wasn't chosen.** That channel or its workspace probably has its own setting, and a channel's own setting overrides an off state above it. Look under the switch on its page for **Set for this channel** or **Set for this workspace**. Clicking **Use inherited setting** next to that text makes it follow the **Slack** page again.

**Someone invited Claude, but `@Claude` returns only a notice.** An invitation doesn't enable a channel. Claude stays silent outside the chosen channels, and a mention produces a notice that Claude is disabled there. In a Slack Connect channel, one shared with another company, not even the notice appears.

**A chosen channel gets no replies although its switch is on.** Check for Slack guests, since Claude is off by default wherever a guest is present. On the channel page's **Advanced** tab, set **How should Claude work in channels with guests** to **Full access** or **Channel only**. A chosen Slack Connect channel needs one of those two values as well.

**A new channel matches an auto-join pattern, and Claude never arrived.** Auto-join patterns bring Claude into public channels by name, but Claude doesn't join while the channel's workspace follows the off state on the **Slack** page. Invite Claude to the channel in Slack, then turn on **Enable Claude Tag in this channel** at the top of the **General** tab on the channel's page.